Whether an administrator must add STS permissions for Claude Platform on AWS depends on how the calling principal gets its access. Every caller needs `sts:GetWebIdentityToken` and `sts:TagGetWebIdentityToken`. With a hand-written IAM policy, the author grants both actions in that policy. No extra grant is needed when the principal has administrator access or one of three AWS managed policies that cover them: `AnthropicReadOnlyAccess`, `AnthropicLimitedAccess`, or `AnthropicFullAccess`.